# Managed Agents in the Anthropic Ruby SDK during September 2026

Support for Managed Agents in anthropic-sdk-ruby grew over several releases in September 2026. The additions fall into three groups: setting up a session, controlling its tools, and reading what happened.

**Setup and credentials.** Version 1.69.0 (2026-09-04) raised the limit on a vault refresh token to 8192 characters. The same release added a `workspace_id` request option for credentials that span several workspaces, and, on the reporting side, Claude Tag category and user breakdowns in usage reports. Version 1.70.0 (2026-09-10) allowed a session to mount a GitHub repository without an `authorization_token`, provided the repository is public.

**Tools.** Auto mode tool permissions for Managed Agents arrived in 1.70.0. That release also gave the web_fetch tool a `content_too_large` error code and, outside Managed Agents, introduced the `user-profiles-2026-09-04` beta value with `external_user_details` on user profiles.

**Events and errors.** Version 1.74.0 (2026-09-28) added typed event type values to the filter on the Managed Agents events list. Two days later, 1.75.0 (2026-09-30) added a refusal stop reason and `stop_details` to session idle events, and repository error types to session errors. An application that mounts repositories and wants those error types therefore needs 1.75.0, although tokenless public mounting dates from 1.70.0.

A move to 1.74.0 or later also brings two features that are separate from sessions. Cache diagnostics became generally available in that release as `diagnostics` on `Message` and `MessageCreateParams`, and `between_tools` joined the thinking types.